A site reliability engineer is used to packing several documents into one YAML file with `---` separators and sharing blocks through anchors. He plans to write his team's approval rules the same way, one document for each team.

The Claude Approvals policy file doesn't allow that layout. `.claude/approvals.yml` must be a single YAML document, or Approvals refuses the file. Anchors, aliases and `!!` tags get at least a warning.

Approvals has its own means for both goals. Rules for one team's directory can go in a policy file inside it, such as `services/billing/.claude/approvals.yml`. Values to reuse go in the top-level `locals` map, and a rule's `use` key lists `"@name"` entries whose keys are copied into the rule. A policy file can use the locals of the policy files above it.